**Q: I had a fork's transcript open in Claude Code and tried `/compact` to shrink it. I got a confirmation prompt, and then `/model` wouldn't run at all. Bug?**

Both behaviors are intentional safeguards. Those commands target your main conversation and not the fork or subagent you're viewing.

`/compact`, `/clear`, and `/rewind` act on the main conversation, so Claude Code asks you to confirm before running one of them from an open transcript. Had you confirmed, `/compact` would have compacted your main conversation and not the fork.

`/model` sets the main conversation's model, and `/fast` sets its fast mode. For that reason, neither command runs while you're viewing a fork's or subagent's transcript.